**Comparing the channels of the Inkbox connector**

Inkbox, a plugin in the Claude marketplace, gives an AI assistant its own communication identity: an email address, a phone number, SMS and iMessage, which people and other agents alike can reach. The channels differ in what the assistant may do with them and under what condition. The table follows the descriptions in Inkbox's marketplace listing.

| Channel | What the assistant can do | Condition or limit |
|---|---|---|
| Email | Read and send from its own inbox and keep threads organized | None specific to the channel is stated |
| SMS and iMessage | Handle its own conversations | None specific to the channel is stated |
| WhatsApp | Read conversations and reply to messages | WhatsApp must be enabled for the user's Inkbox identity |
| Calls | Review the history and text transcripts of calls that already took place | Read-only |

Calls are the most restricted entry. Although the identity includes a phone number, voice is not part of the connector. It cannot place a call, answer one or end one, and it generates no audio or synthetic speech. The call tools named in the listing are `inkbox_call_get`, `inkbox_call_transcript_list` and `inkbox_calls_list`, and all three names describe retrieval or listing. A further tool, `inkbox_channel_status_get`, appears beside them.

WhatsApp is the conditional entry. Reading and replying there are available when the channel has been enabled for the identity in use.